**tres-data-collection-commit: the sequence in its worked examples**

The tres-data-collection-commit skill belongs to the TRES Finance plugin in the anthropics/claude-plugins-community GitHub repository. It triggers a "Commit," the job that pulls on-chain data into TRES Finance for onboarded wallets. Its worked examples script Claude through a fixed order:

1. Run `get_viewer` to identify the org.
2. Ask whether to collect full data (transactions plus balances) or balances only.
3. Ask whether to target all wallets or specific wallets.
4. Show a summary and wait for confirmation.
5. Run `triggerCommit` and report the result.